**Q: Won't adding a non-standard keyword like `x-mcp-header` make my MCP tool schema fail validation?**

Not with default validator behavior. `x-mcp-header` is the extension from SEP-2243 (created 2026-02-04, Final) that marks a Model Context Protocol tool parameter for mirroring into an HTTP header on the Streamable HTTP transport. Existing JSON Schema validators ignore unknown keywords by default, so adding it doesn't break existing schema validation, and tools that don't understand the extension simply skip it. The keyword also follows an established pattern: extension keywords starting with `x-` are supported by JSON Schema and widely used in ecosystems like OpenAPI, so tool authors and SDK developers already know the approach. For authoritative requirements, rely on the current MCP specification.